**Event-driven or interpreted: which Claude Code extension is it?**

Some automation in Claude Code starts because a lifecycle event happened, with no decision from Claude involved. Events like `SessionStart` and `PostToolUse` set off that kind, which is called a hook, and what it executes can be a subagent, an LLM prompt, an MCP tool call, an HTTP request, or a shell command. Other behavior comes from written instructions that Claude interprets, so results may differ between runs. That second kind is a skill, and it starts either when you enter `/<name>` or when Claude sees that its description fits the task.